A backend team shares a Claude Code skill for fixing bugs, and reviewers keep asking which numbered placeholder holds the ticket and which holds the branch. The maintainer left a comment as a reminder, but she would prefer placeholders that explain themselves.

Named arguments solve this. A Claude Code skill can declare names in the `arguments` list of its frontmatter, the YAML block at the top of `SKILL.md`, and then use each name with a `$` in the body.

```yaml
---
name: fix-bug
description: Fix a tracked issue on a given branch
arguments: [issue, branch]
---

Fix issue $issue on the branch $branch.
```

Names map to positions in the order they are listed. With `arguments: [issue, branch]`, `$issue` expands to the first argument and `$branch` to the second. Running `/fix-bug 482 hotfix` therefore gives Claude `Fix issue 482 on the branch hotfix.`